# The Tab Context footer in Claude's browser use tool

The browser use tool (`browser_toolset_20260801` in a Messages API request) gives Claude member tools such as `navigate`, `left_click` and `screenshot`, which your application executes in its own browser. Your application knows which tabs exist, and it reports them in a `browser_state` content block inside a `tool_result`. The API converts that block into text for Claude.

Four members manage tabs: `new_tab`, `switch_tab`, `close_tab` and `list_tabs`. On results of all other members the block is optional. It belongs there when the set of open tabs changed, a different tab became active, a title or URL changed, or `state_changes` has a side effect to report. Whenever it is sent, `tabs` is the complete inventory.

If a result contains text as well as the block, the API adds a blank line and a footer, which spares Claude a `list_tabs` call:

```text
Tab Context:
- Executed on tab_id: tab-1
- Available tabs:
  • tab_id tab-1: "Documentation" (https://example.com/docs)
  • tab_id tab-2: "Pricing" (https://example.com/pricing)
```

`Executed on` identifies where the call ran. That is the `tab_id` in the call's input if there was one, and the active tab if not. Unlike `list_tabs` output, these lines never show `(current)`.

Rendering is the API's job, so your application sends only the structured block and never types the footer out. The API also deduplicates: tab state identical to what was already rendered isn't repeated on later results, so attaching the block often costs nothing.

Three kinds of result produce no footer despite carrying the block: every `zoom` result, a result lacking a `text` block (unless its block reports a download event), and a result with empty `tabs` on a call that had no `tab_id`, since no tab can be named.